# Pre-Release Build Checklist for Applications Using the Anthropic Java SDK

Two build-level topics deserve a check before shipping an application that includes the Anthropic Java SDK: the Jackson version and the ProGuard or R8 setup.

## Jackson

Jackson is the library that the SDK uses to serialize and deserialize JSON.

- **Confirm the version in the build.** The SDK's default dependency is Jackson 2.19.4, and anything from 2.13.4 upward is compatible.
- **Look for overrides.** A Maven or Gradle config can override the default version. If the SDK detects an incompatible version at runtime, it throws an exception.
- **Search the code for `checkJacksonVersionCompatibility`.** This option on `AnthropicOkHttpClient` and `AnthropicOkHttpClientAsync` can disable the version check. It is meant for the case where the SDK threw the exception and the developer is certain that the version is compatible. With the check disabled, there is no guarantee that the SDK works correctly.
- **Schedule an upgrade if the version is old.** Older Jackson releases contain bugs that can affect the SDK. The SDK does not work around all of them and expects users to upgrade Jackson instead.

## ProGuard and R8

- **Do not treat reflection as a blocker.** The SDK uses reflection, but `anthropic-java-core` is published with a configuration file containing keep rules, so the SDK is usable with ProGuard and with R8.
- **Start from the automatic path.** Both tools should find the published rules and use them without extra work.
- **Fall back to copying.** When necessary, copy the keep rules manually.